**We lean toward open tooling, though a managed service would be nice. What fits for Claude API traces?**

Look at Elastic and Grafana Cloud, both partner platforms that accept Claude's OpenTelemetry traces. Elastic provides observability built on open source. Grafana Cloud is an open observability platform that is fully managed, which matches your second preference.

The transport is the OpenTelemetry Protocol (OTLP), and the Claude API and the Anthropic SDK can send to any platform that accepts it. One convenience applies to partners: with the Full content mode, where spans (trace steps) include prompts and responses, each span holds up to 0.75 MB of content by default, and selecting a partner as the **Provider** makes the Claude Console set a limit that platform accepts.